**Questions and Answers: Banks, Retailers and Valuation Metrics in Comps**

These answers reflect the comps-analysis skill, which Anthropic's financial-services repository includes in its market-researcher plugin to guide Claude in building comparable company analyses.

**Why does a financial services comps sheet omit EBITDA?**
The skill skips Gross Margin and EBITDA for this sector on the ground that they are not meaningful for banks. ROE, ROA, Efficiency Ratio and P/E are the must-haves, with Net Interest Margin and Loan Loss Reserves available as options.

**What does a retail or e-commerce sheet need?**
Revenue Growth, Gross Margin and Inventory Turnover are required. Same-Store Sales and Customer Acquisition Cost are optional, and heavy R&D or CapEx metrics are left out.

**Which metrics help find an undervalued company?**
For "Which company is undervalued?", attention goes to Market Cap, P/E, EV/Revenue and EV/EBITDA, where EV is Enterprise Value. Growth metrics and operational details are set aside.

**And the most efficient one?**
"Which company is most efficient?" calls for Asset Turnover along with Gross Margin, EBITDA Margin and FCF (free cash flow) Margin. Absolute dollar amounts and size metrics are skipped.

**What optional valuation metrics exist, and when do they fit?**
Seven are listed, each tied to a context. Price/Book fits asset-heavy businesses, and Debt/Equity fits capital structure analysis. ROE/ROA serves profitability comparison, Revenue/EBITDA CAGR (compound annual growth rate) serves trend analysis, and Asset Turnover, calculated as Revenue/Assets, serves operational efficiency. The PEG Ratio is meant for growth companies and FCF Yield for cash-focused analysis.

**Should all seven go in?**
No. The skill's key principle asks for 3-5 core multiples that matter for the industry, and it tells Claude not to include every possible metric just because it can.